To read a list of Claude Managed Agents agents into a Terraform configuration, use the public beta Anthropic provider (`anthropics/anthropic`). Five optional arguments shape the request: `betas` for extra beta header values, `created_at_gte` and `created_at_lte` for creation-time bounds, `include_archived` for archived agents, and `max_items` for a fetch limit. The results arrive in a read-only attributes list called `items`. The data source that does this is `anthropic_beta_agents`.

```hcl
data "anthropic_beta_agents" "some" {
  include_archived = true
  max_items        = 10
}
```